**The sample code ran and returned a token. Is the user signed in?**

Not yet. Copying the Sign in with Claude examples gets a back end as far as receiving a signed JWT from `auth.claude.com`, but nothing in them confirms that the token can be trusted. Two tasks remain for the developer: confirming Anthropic's signature with a JWT library, and refusing the token unless `iss`, `aud`, `exp` and `nonce` are all acceptable. Together these make up ID token validation, which comes before any claim is used. Because the feature is a Beta Service, its endpoints, parameters and behavior may change.